Fine-tuning of Claude, meaning the retraining of the model on a custom dataset so that it adapts to a use case such as legal summarization, is currently available only through Amazon Bedrock. A developer who plans to fine-tune Claude therefore needs to do that work on Amazon Bedrock, since no other platform offers it at this time. An AWS launch blog post about fine-tuning Anthropic's Claude 3 Haiku in Amazon Bedrock gives additional details.